**How many Activity Feed events should I expect from each kind of credential edit on a Claude Tag Bundle?**

Three actions record both a credential event and a rule event: adding a credential, deleting it, and changing its hosts. A "rule" is a domain entry, or the hosts and paths that get a Bundle credential.

The two update events overlap only on hosts:

* `ccr_agent_proxy_credential_updated` is recorded when a credential's name, hosts, or `auth` change.
* `ccr_agent_proxy_rule_updated` is recorded when a credential's hosts or paths change, or when a domain entry changes.

A rename or an `auth` change therefore falls under the credential event, and a paths change falls under the rule event. The Claude Tag API is a beta limited to Claude Enterprise organizations.